# How to turn on strict tool use with the Python SDK

Strict tool use is the Claude API feature that makes Claude's tool arguments follow the tool's JSON Schema. Enabling it takes three steps.

**Step 1: Write the schema.** Describe the arguments in `input_schema`. The format is standard JSON Schema, but with limitations: strict tools support only a subset of it.

**Step 2: Add the flag.** Put `"strict": true` (written `True` in Python) at the top level of the tool definition, next to `name`, `description` and `input_schema`.

**Step 3: Read the call.** Validated arguments come back in tool use blocks, at `response.content[x].input`, where `x` is the position of the block.

This request to `claude-opus-5-6` combines the first two steps:

```python
client = anthropic.Anthropic()

response = client.messages.create(
    model="claude-opus-5-6",
    max_tokens=1024,
    messages=[{"role": "user", "content": "What's the weather like in San Francisco?"}],
    tools=[
        {
            "name": "get_weather",
            "description": "Get the current weather in a given location",
            "strict": True,
            "input_schema": {
                "type": "object",
                "properties": {
                    "location": {
                        "type": "string",
                        "description": "The city and state, e.g. San Francisco, CA",
                    },
                    "unit": {
                        "type": "string",
                        "enum": ["celsius", "fahrenheit"],
                        "description": "The unit of temperature, either 'celsius' or 'fahrenheit'",
                    },
                },
                "required": ["location"],
                "additionalProperties": False,
            },
        }
    ],
)
print(response.content)
```

The resulting tool use block looks like this:

```json
{
  "type": "tool_use",
  "name": "get_weather",
  "input": {
    "location": "San Francisco, CA"
  }
}
```

Here `location` is present, as the `required` list demands, and `unit` is absent, which the schema allows because that list does not include it. Provided the stop reason of the response is `tool_use`, the `input` object strictly matches `input_schema` and `name` refers to a valid tool.